**When does the clock start on a Claude resumption token: when I sent the request, or later? We have a nightly job that continues paused turns.**

It starts with the response that returned the token. Under Resumable Messages, a beta feature of the Claude API (header `resumption-2026-10-08`), a resumption token expires 24 hours after that response, so the request that continues the paused turn has to be sent within that window. Record the time of the response next to the token, and have the nightly job compare against it. That schedule won't suit every token, though. An `available_on_other_model` token expires after only 5 minutes, so handle it right away instead of leaving it for the nightly run.